On research tasks, spending more raised the score at one step and failed to at the next. With every model at default effort on the Messages API, moving from Claude Sonnet 5.5 to Claude Opus 5.5 added 2.4 points for 1.5 times the cost per task. Moving on to Claude Fable 5.2 multiplied Opus 5.5's cost by 2.9 and lost 1.9 points; relative to Sonnet 5.5, it meant 4.3 times the cost without a measurable improvement. Anthropic took these figures from the 44 DeepResearch Bench II tasks scored for every model, not the full 50.